# Decision guide: where should a new Claude Tag credential apply?

Claude Tag connectors give Claude its own credential for a tool, and anyone in a Slack channel where a connector applies can use it through Claude. An admin (**Owner** role or **Claude Tag Admin** permission) picks the starting point according to the reach wanted.

**All of Slack.** Add it from the **Claude's connectors** tab. A service's first credential turns on in every workspace and channel on saving. A later credential for a service already on that tab, or for a custom connector host already there, starts off everywhere until you choose its places.

**One workspace or channel from the start.** In **Organization settings > Claude Tag**, open the **Channels** tab under **Claude's access** and go to that place's page. Click **Add** under **Claude's access**, select **Connector**, choose the service under **Connect new** (or **Custom connector**) on the dialog's **Connectors** tab, click **Continue**, enter the dedicated account's credential, and click **Connect**. Only that place receives it, though a workspace's credential extends to all of that workspace's channels.

**Some channels.** Add it from **Claude's connectors**, then restrict it on its page.

**Nowhere until you decide.** Add it to a new bundle, which leaves it off everywhere until you choose where it applies.

**A shared or external channel.** Give the narrowed credential its own bundle and list that single channel under the bundle's **Where it applies**, which keeps it out of every other place.

A credential connected from one place's page can be extended later. On the connector's page, pick it in each place's row under **Assign access**, and use **Add place** when a place is missing from the list.